A freelance bookkeeper knows that regular LinkedIn posts bring in clients, but she keeps putting them off. Scheduling, finding ideas and checking results each mean a different screen, and she already spends much of her day in conversation with Claude.

Taplio, listed as a plugin on the Claude marketplace at claude.com/marketplace/plugins/taplio, addresses those three chores. Its listing describes the purpose in one line: "Run your LinkedIn by talking to Claude." The plugin schedules content, pulls inspiration from what Taplio describes as a database of 5M+ viral posts, and returns analytics as plain answers.

The listing carries an "Add to Claude" button. Before the plugin is useful to her, she needs a Taplio account on a plan that includes API access, with her LinkedIn connected. After that she asks in plain language, and Taplio says no tab switching or copying and pasting is involved.